**Keeping Claude Code from stalling on permission prompts**

*I leave Claude Code working overnight and come back to find it stuck on a "may I run this?" prompt from hours ago. Can it just carry on?*

Turn on `permissions.denyInsteadOfPrompting`, a Boolean setting available in Claude Code v2.1.319 or later. When it's `true`, a tool call that would have waited for your approval is denied, and the turn keeps going.

```json
{
  "permissions": {
    "denyInsteadOfPrompting": true
  }
}
```

The key is unset by default, which is why calls needing approval currently prompt you. Set it in user settings, managed settings, or `--settings`. A session can still pause on the workspace trust dialog and on project MCP server approval, so answer those before walking away.